**Does switching search variants change which fields are read?**

It does not. Suppose a `search_files` tool has an argument called `file_types`. That argument name is searchable text, along with any description attached to an argument, the tool's own description and the tool's name. All four fields are covered whether Claude sends a regex pattern or a natural language query. The two options, both part of the Claude API's tool search tool on Claude 4.5 and later models, are `tool_search_tool_regex_20251119` for patterns and `tool_search_tool_bm25_20251119` for natural language.